**Who blocks private addresses when Sandbox Runtime's proxy is chained**

Keeping requests away from private addresses becomes the upstream proxy's job once Anthropic Sandbox Runtime's proxy is chained behind another one, because the upstream receives only a host name that has been neither resolved nor checked. Two more consequences follow from chaining. Certificate verification happens on each of the two hops, so a private authority used by the upstream, for listening or for decrypting, has to be listed in `NODE_EXTRA_CA_CERTS`. And any credential the decider process attaches is visible to an upstream that decrypts. These conditions apply whenever `srt-proxy` runs with `--parent-proxy`.